**One real task versus ten demos**

A one-page brief built from a folder of PDFs, a status update drafted from last week's messages in a single Slack channel, and a messy spreadsheet with its columns cleaned and a chart produced are three examples of real first tasks. Anthropic suggests them in its product guide for Claude Cowork, which says "Don't start with a toy prompt." The guide claims that a user learns more from one real task than from ten demos about where Claude Cowork is strong, where it is weak, and what kind of context it needs.